**One org's customer-managed key is down and its transcripts 503. Should I pause the entire Compliance API job and call Anthropic?**

Neither step is called for yet. An unusable customer-managed encryption key produces persistent "Captured content is temporarily unavailable" 503s only on that organization's local session transcripts (local sessions are those run on users' machines). Transcripts in your other linked organizations are unaffected, and so is session metadata everywhere, including in the organization with the key problem. Stop walking that one organization's transcripts and let the rest of the job continue.

As for Anthropic, check the key's status in your key management service first. Contact your Anthropic representative about this case only if the error continues while the key is usable, and include the `request-id` response header when you do.